**My cleanup job waits until every thread in a multiagent Claude Managed Agents session, coordinator included, has reported a thread-ended webhook. It hangs forever, always one short. Why?**

The missing one is the primary thread, which never sends that event. `session.thread_terminated` covers child threads only, and it fires when a child completes its work or when the thread is archived. The end of the primary thread shows up as `session.status_terminated`, which is sent when the session ends on completion or on error.

Subscribe to both types, count children with the first, and close out the primary thread with the second. The same restriction applies to `session.thread_idled`: it reports child threads only, while `session.status_idled` reports idling at the session level.